# Tool search in the Claude Agent SDK

An agent needs a definition of each tool it can call, and those definitions take up room in the model's context window. The Claude Agent SDK's tool search feature lets an agent work with hundreds or thousands of tools without holding all of their definitions at once. The agent searches the tool catalog and loads only the tools that the job requires, at the moment it requires them.

## Two problems of large tool libraries

The first problem is space. Fifty tool definitions can use 10-20K tokens of the context window, and those tokens are no longer available for the actual work. The second problem is accuracy: tool selection gets worse once more than 30-50 tools are loaded together. Loading fewer definitions helps with both.

## What the agent sees

While tool search is active, the SDK withholds tool definitions from the context window and gives the agent a summary of the available tools. When a task calls for a capability that isn't loaded yet, the agent runs a search. By default, up to five of the most relevant tools are then loaded into context.

## Which tools are covered

Tool search applies to all registered tools. A tool served by a remote MCP (Model Context Protocol) server and a tool defined in a custom SDK MCP server are treated alike. Core built-in tools such as Bash, Read, and Edit are handled differently: the SDK loads them upfront, so the agent has them without a search.